At the end of a run the user is meant to learn two things in a short message: the location of the written solution, and whether the problem is fully resolved or, in the proof file's own wording, what is left open. This closing step is prescribed by `/math-proof:solo`, a skill in the math-proof plugin of anthropics/claude-plugins-official, and it comes after `proof.md` has been saved in the run directory.